Twenty cents per million cached tokens can result from two different calculations: 5% of the $4 base input price of Claude Opus 5.6, or 2.5% of the $8 base input price of Claude Fable 5.2. The percentage is the prompt caching read rate, and it depends on the Claude model. The 5% rate also covers Claude Opus 5.5, Claude Sonnet 5.6 and Claude Sonnet 5.5. The 2.5% rate also covers Claude Mythos 5.2, Claude Fable 5.1 and Claude Mythos 5.1. Remaining models, Claude Fable 5 included, pay 10%.